**How pairwise blind comparison works and when it is more accurate**

In pairwise blind comparison, a judge receives the input plus two candidate outputs, typically one from the current Claude-powered system and one from a baseline, and selects the better of them. A short rubric may guide the choice but is optional. The method suits questions that are comparative by nature, such as a model migration or v1 against v2. With fuzzy quality criteria it tends to be more accurate than scoring each side alone and subtracting, as judges compare two outputs better than they place one on an absolute scale.